# Messages in the C# `Anthropic` package: writing, reading, content

A message in a Claude Messages API request has a role (user, assistant or system) and content. Version 12 of the C# `Anthropic` package modeled it as one class with settable `Role` and `Content`. Version 13, which uses API version `2026-10-21`, makes `MessageParam` and `BetaMessageParam` unions of three classes, one per role.

## Writing

The class name states the role, so the `Role` assignment is deleted:

```csharp
// v12
Messages = [new() { Role = Role.User, Content = "Hello, Claude" }],

// v13
Messages = [new UserMessageParam { Content = "Hello, Claude" }],
```

The shorter `new UserMessageParam("Hello, Claude")` is valid as well. An implicit conversion turns each class into the union. The `Role` enums of `Anthropic.Models.Messages` and `Anthropic.Models.Beta.Messages` no longer exist. `ClearAt` and `OutputConfig` can be set on `BetaSystemMessageParam` and nowhere else.

## Reading

`Role` and `Content` remain on the union but can't be set, which means a `with` expression has to target the role's class. `Role` holds a `MessageParamRole`, or a `BetaMessageParamRole` in beta:

```csharp
if (message.Role.Value() == MessageParamRole.Assistant) { }
```

To obtain the role's class, use `TryPickUser`, `TryPickAssistant`, `TryPickSystem`, `Switch` or `Match`.

## Content classes

| v12 | v13 |
| --- | --- |
| `MessageParamContent` | `MessageContentParam` |
| `BetaMessageParamContent` | `BetaMessageContentParam` |

System messages have separate classes. `SystemMessageParamContent` accepts a string or a list of `TextBlockParam`, and `BetaSystemMessageParamContent` accepts a string or a list of `SystemMessageContentBlock`. Neither a `List<ContentBlockParam>` nor a `List<BetaContentBlockParam>` converts to system content any more. Because `BetaSystemMessageParam` treats `Content` as optional, `BetaMessageParam.Content` can be `null`.